Should a busy auction-listing assistant flip the switch on its current workspace or start a fresh one? The team wants the record of Anthropic staff access to have as few holes as possible.

That record is Access Transparency, a Compliance API feature. In an organization carrying Enterprise Frontier Safeguards (EFS) customers' traffic, recording starts up to 2 hours after it turns on, and access in those hours might get no record. A workspace created with EFS on has Access Transparency on before its first request, yet the same delay can apply.

The difference is what lingers. In a workspace already carrying traffic, requests sent soon after it turns on can stay uncovered for as long as they're kept. Moving that traffic to a new workspace avoids this lasting gap. The rules hold on Claude Platform, Claude Platform on AWS, and Claude Models on Google Cloud (Anthropic managed).